**Ops says the wiki MCP server was mapped in our Claude Enterprise tunnel config last week. Do I need to redo that before anyone can use it in claude.ai?**

No. Serving an MCP server through a Claude Enterprise MCP tunnel takes two pieces. One is a route, the entry in the tunnel stack that maps a name to the server's internal URL. The other is a custom connector in claude.ai, and each MCP server needs one. Your ops team has handled the route, so the connector is the only step left. Adding it takes the Owner or Primary Owner role, so if you hold neither, ask someone who does.